**How to show "waiting" and "picked up" on messages sent to a Managed Agent**

Suppose a user types three instructions to a Claude Managed Agents session while the agent is busy. You want each one on screen immediately, with a label that changes as the agent reaches it. The steps use the TypeScript SDK.

**Step 1: render locally.** Draw the message as soon as the user submits it. This is an optimistic message, shown before the server has assigned it an ID.

**Step 2: link it to the server's ID.** Stream events are identified by a server-assigned `event.id`, and matching that to your local copy is left to the application. The usual choices are the return value of `events.send()` or FIFO (first in, first out) ordering.

**Step 3: watch `processed_at`.** Each event on the session stream includes this ISO 8601 field, which is set when processing of the event finishes. A `user.message` shows up twice: with `null` while it waits behind earlier events, and with a timestamp once the agent has processed it.

```ts
for await (const event of stream) {
  if (event.type === 'user.message') {
    if (event.processed_at == null) onQueued(event.id)
    else onProcessed(event.id, event.processed_at)
  }
}
```

Here `stream` is the session's event stream, and `onQueued` and `onProcessed` are your own functions that set the "waiting" and "picked up" labels.

**Step 4: treat a Stop button with care.** A `user.interrupt` follows the same two-sighting pattern, with one exception. If it is sent while the session is paused at its budget, it is accepted and ignored, and it never appears on the stream. A label that waits for its echo would not change in that situation.